Last Monday a junior lawyer downloaded the seller's whole document room as a zip file and reviewed from that copy. On Thursday she learned that an amendment had been uploaded on Tuesday, and her notes never saw it.

For data room diligence in Claude Cowork, the fix is a connector, which lets Claude work directly with a system. With the Box connector, Claude reads the data room directly, so diligence runs against the indexed document set instead of a downloaded zip. With the Datasite connector, Claude reads the deal room itself, putting every contract, consent, and schedule in the index in scope. Either way the review runs against the live index, so late uploads aren't missed. She adds a connector for each tool she wants Claude to use, and she controls the permissions and access.